**Q: First week with TypeScript and Claude. What does a streamed tool-calling run look like from start to finish, and where do the `await`s go?**

Use the TypeScript SDK's beta tool runner, which runs your tools for you, and set `stream: true`. In this example `calculateSumTool` is a tool defined with the SDK helpers, and the model is `claude-opus-5-6`.

```typescript
const client = new Anthropic();

const runner = client.beta.messages.toolRunner({
  model: "claude-opus-5-6",
  max_tokens: 1024,
  messages: [{ role: "user", content: "What is 15 + 27?" }],
  tools: [calculateSumTool],
  stream: true
});

for await (const messageStream of runner) {
  for await (const event of messageStream) {
    console.log("event:", event);
  }
  console.log("message:", await messageStream.finalMessage());
}

console.log(await runner);
```

Creating the runner takes no `await`. Both loops are `for await`: the outer one over turns, the inner one over events. You await `finalMessage()` for each turn's accumulated message, then `await runner` after the loop.